The night before an executive review, a customer success lead named Gareth has a churn analysis he wrote himself and a nagging doubt that he counted the wrong group somewhere. He wants a second reader who checks the reasoning.

Anthropic's Data Analyst plugin, in anthropics/knowledge-work-plugins, has the `/validate` command for checking work before it is shared, and its README illustrates a run:

```
You: /validate [shares analysis document]
```

In that illustration, Claude reviews the methodology, checks for survivorship bias in the churn analysis, and verifies the aggregation logic. It then flags a problem: "Denominator excludes trial users which could overstate conversion rate by ~5pp", where pp means percentage points. It ends with a confidence verdict, "Ready to share with noted caveat". Those findings belong to the README's example, and Gareth would share his own document the same way.